**Q: New to hillclimbing here. If I peek at `state.json` mid-run, is there a readable recap of how things are going and which variant is ahead?**

Look in the optional `summary` object of the hillclimb `state.json`:

```ts
summary?: {
  narrative?:    string,
  best_variant?: string,
}
```

`summary.narrative` is a running executive summary in markdown, authored by the model. It gets rewritten after every round, so the text you read mid-run will be replaced, and it is eventually finalized as a 4-part summary. `summary.best_variant` holds the id of the best variant, a value like `"baseline"` or `"v1"` that matches an entry in `variants`. Both fields are optional, so a given state may lack either one.